A Claude API request that switches from Claude Opus 4.6 to Claude Opus 5.6 gets a different default for one setting: it goes from `high` to `medium`. Claude Sonnet 5.6 and Claude Haiku 5.5 use `medium` as well, whereas Claude Fable 5.2 matches Claude Opus 4.6 at `high`. The setting in question is the effort parameter, which steers how much a model thinks under adaptive thinking.